`signature` is the field of a Claude API thinking block that holds Claude's full thinking in encrypted form. The API uses it for two jobs: verifying that Claude wrote the block, and restoring the reasoning on later requests. The value is opaque, so application code shouldn't parse it or rely on its length. Changing the `display` setting, which controls the visible thinking text, has no effect on it, as the signature is identical for every `display` value.